Before letting Claude commit to her e-learning company's repository through Google Cloud, Olga asks whether the sign-in leaves anything behind in the working folder. She doesn't want a stray file swept into a commit.

It does leave a file. In the Claude Code GitHub Actions workflow for Google Cloud's Agent Platform, the `google-github-actions/auth` step signs in to Google Cloud and writes a credentials file into the checkout, the copy of the repository where the job runs. To keep that file out of commits, Olga adds this pattern to `.gitignore`:

```
gha-creds-*.json
```

The entry belongs in the `.gitignore` file on each branch that Claude commits to. Her team has a main branch and two release branches where Claude will commit, so she makes the change on all three.